A developer at a property management company has an agent that reviews hundreds of leases in one job, and the finance team asks what extra fee the company pays each time the agent fans the work out to many helpers. In Claude Managed Agents (beta), that fan-out is a workflow run: the execution of a program that the agent writes to run many agents and combine their results.

There is no extra fee to report, because a workflow run has no price of its own. The tokens that its agents use are billed the same way as the session's other tokens, at the rates of whichever model each agent uses. The run's model requests also count toward the session's budget, so a budget set on the lease-review session covers the helpers' requests too.